**Q: What agents come with math-proof, and what names should I look for in my list?**

The math-proof plugin for Claude Code ships three sub-agents for its multi-agent siege skill (`/math-proof:siege`): `math-proof-judge`, `math-proof-worker` and `math-proof-worker-deep`. The first runs the judge steps, such as writing questions and keeping the ledger of claims, and the other two answer those questions as workers. Your agent list normally shows them under plugin-scoped names, with the plugin's name as a prefix:

```
math-proof:math-proof-judge
math-proof:math-proof-worker
math-proof:math-proof-worker-deep
```

The versions without the `math-proof:` prefix are what the skill calls the bare names.